**`could not be given to a hook that checks it`**

`could not be given to a hook that checks it` is one of two phrases that can appear in what Claude gets back in Claude Code when a mod's hook is involved in a failed copy. The other is `a hook that checks this result could not hand back its answer`. Both relate to hooks that check an action, such as a `tool.call` hook, and both mean Claude Code couldn't copy a value to or from that hook. The transcript or debug log line for the same failure says `call refused` or `result withheld`.